When you want one skill (a `SKILL.md` file of instructions for Claude) available in every Claude Code project on your computer, save it as `~/.claude/skills/<skill-name>/SKILL.md`. For example, `~/.claude/skills/summarize-changes/SKILL.md` works in any project you start on that machine. It will be missing from Cowork and from cloud sessions, because those don't read this folder. A skill saved this way is called a personal skill.